Some Idira Secure Workload Access (SWA) workloads that call the Claude API through Workload Identity Federation would rather hold their JWT-SVID (the JWT carrying the SPIFFE ID) in memory than read it from a spiffe-helper file. If the workload's language supports the approach, which not all do, the developer adds a third-party SPIFFE library and writes a function that asks the SWA Agent for the token. Handed to the Anthropic SDK, that function is called a token provider.